**Can I run `screen-deal` with no file attached?**

You can. The `screen-deal` slash command in the private-equity plugin of Anthropic's anthropics/financial-services repository, which screens an inbound deal, treats its argument as optional. That argument is the path to a CIM or teaser file, as the hint in the command's front matter shows:

```
argument-hint: "[path to CIM/teaser file]"
```

When you supply a path, the command tells Claude to use that file. Leave the path out, and Claude is instead told to ask you for the deal materials or for a description of the deal. The command's wording is: "If a file path is provided, use it. Otherwise ask the user for the deal materials or description."